**Keeping a Kotlin MCP server alive until its session closes**

After a Kotlin Model Context Protocol (MCP) server has its `Server` object and its STDIO transport, it has to stay running for as long as the session is open. The weather tutorial achieves this by waiting at `done.join()` on a `Job`, which is completed when the session closes. The pieces of the MCP Kotlin SDK involved are `createSession` and `onClose`, wrapped in `runBlocking`:

```kotlin
runBlocking {
    val session = server.createSession(transport)
    val done = Job()
    session.onClose { done.complete() }
    done.join()
}
```